`json.Unmarshal([]byte(variant.Text), &contact)` decodes Claude's JSON into a struct in the Claude Go SDK's raw-schema pattern for structured outputs, where the response follows a JSON schema. It runs in the `anthropic.TextBlock` case of a type switch over each block of `message.Content`. Struct tags map schema keys onto fields.

```go
type ContactInfo struct {
	Name          string `json:"name"`
	DemoRequested bool   `json:"demo_requested"`
}

for _, block := range message.Content {
	switch variant := block.AsAny().(type) {
	case anthropic.TextBlock:
		var contact ContactInfo
		json.Unmarshal([]byte(variant.Text), &contact)
	}
}
```